**Empty-text thinking blocks are complete**

An empty-text thinking block from the Claude API carries its reasoning, encrypted, in the `signature` field:

```json
{ "type": "thinking", "thinking": "", "signature": "..." }
```

Code that skips blocks like this does harm on models with preserved thinking, such as Claude Opus 5.6 and Claude Sonnet 5.6. Skipping every one means Claude loses that reasoning. Skipping only some opens a gap, and the thinking after the gap becomes invalid. Send these blocks back in order with the rest of the response's `content` array.